**A consent page that silently blocks the `claude://` link**

A user of Claude Desktop on 3P (third-party) can reach the authorization server's consent page for a plugin's remote MCP server, see no browser error, and still have the sign-in time out because the `claude://` link never reached the app within five minutes. One explanation lies in a response header. Inspect what the authorization server, or any proxy ahead of it, sends as `Content-Security-Policy`, and check whether its `form-action` directive allows `claude:`.